**I've contributed to plenty of Jupyter repos, so I assume I should clear all cell outputs before opening a PR to claude-cookbooks?**

That habit doesn't apply here. The Claude Cookbooks repository keeps notebook outputs on purpose. Its CONTRIBUTING.md states: "Notebook outputs are intentionally kept in this repository as they demonstrate expected results for users." Someone reading a cookbook can see what each cell should produce, so the saved outputs are part of what the notebook offers. When you submit a notebook to anthropics/claude-cookbooks, leave the outputs in place rather than stripping them out.